**`2K` and `4K` in Nano Banana 2**

`2K` is the resolution that the QuickDesign skill, part of the `quickdesign` plugin in anthropics/claude-plugins-community, says to default to in Nano Banana 2 (Gemini 2.5 Flash Image) for talking-head, selfie and lifestyle edits. `4K` is reserved for one case: the video integrates a product with fine detail, such as engraving, label text or stitching, and pixel fidelity matters in the downstream Seedance render. In the QuickDesign CLI the default is written as this flag:

```bash
--resolution 2K
```